**cli_project.zip: the MCP course starter project**

`cli_project.zip` is the starter project for the Claude Academy course "Introduction to Model Context Protocol". It is a command-line chatbot with a Model Context Protocol (MCP) client and an MCP server, whose code is in `mcp_server.py`. Setup has two steps after extracting the archive: add an Anthropic API key to the `.env` file, then install dependencies with uv (recommended) or pip. The project uses version 1 of the MCP Python SDK, and its setup installs that version.